**Q: For debugging I want metadata from the HTTP response that the `Message` object doesn't show. Must I drop the SDK and hand-roll the request?**

Stay in the Anthropic Python SDK and insert `.with_raw_response` before `.create`. It is intended for cases where you need raw headers or other response metadata, and you call it with arguments such as `model`, `max_tokens` and `messages`:

```python
raw = client.messages.with_raw_response.create(
    model="claude-opus-5-6",
    max_tokens=1024,
    messages=[{"role": "user", "content": "Summarize HTTP in one line."}],
)
print(raw.headers)
message = raw.parse()
```

`raw.headers` holds the response headers. The object in `raw` is not yet the message; `raw.parse()` converts it into the `Message` that `messages.create()` would have returned, so the rest of your code can handle it as usual.